**One chat, two spend categories**

Suppose Claude uses a Claude Science plugin skill in one reply, then answers a follow-up question in the same chat without touching the plugin. The follow-up isn't Claude Science spend, because attribution depends on each reply and not on the chat as a whole. A reply that uses none of the plugin's tools or skills counts as Chat or Cowork spend.